Hook events in Inference hooks for Claude Enterprise are each tied to organization settings that determine whether the AI security server, the HTTPS service returning allow or deny verdicts, is consulted. The `prompt` event requires **Check prompts and tool calls**, which is on by default. The `tool_call` event requires that same setting together with **Validate tool calls**. The `file` event, part of the beta file checks, requires **Check files**.